Effort level is a Claude Code setting that controls how much work Claude does on a request overall. It covers more than "thinking time." According to Lydia Hallie's July 7, 2026 article on claude.com, it does include how long the model thinks, but it also affects how many files Claude reads, which tools it uses, how much it verifies, and how far it pushes through a multi-step task before checking in with the user.